The Model Context Protocol (MCP) is made up of four projects. The MCP Specification outlines the implementation requirements for clients and servers. The MCP SDKs implement the protocol in different programming languages. The MCP development tools, which include the MCP Inspector, help developers build servers and clients. The MCP Reference Server Implementations, hosted at github.com/modelcontextprotocol/servers, are reference implementations of MCP servers.